Omar runs a small consultancy that builds integrations for clients, and he is drafting an internal rule: new connectors for AI applications should use only libraries from the first classification group. His developers know Ruby, Swift and Kotlin, and he assumed that only Python and TypeScript would qualify.

The list is longer than he expects. The official Model Context Protocol (MCP) SDKs, which build MCP servers and the clients that connect to them, are sorted into tiers by feature completeness, protocol support, and maintenance commitment. In the 2026-07-28 MCP documentation, seven SDKs are Tier 1: TypeScript, Python, C#, Go, Rust, Ruby and Swift. Omar's Ruby and Swift developers therefore meet his rule without switching languages. Kotlin does not, because it is Tier 3, alongside PHP, while Java is Tier 2.